Kenji is planning a school trip in Claude Desktop when Claude suggests an app in the chat. He has never registered with it and doesn't want to leave to fill in a separate sign-up.

The app is labeled "No account needed," so Sign in with Claude (beta) lets him create the account while connecting. This works on the web and in Claude Desktop, but not in Claude Mobile or on Enterprise plans.

1. Click "Connect" or "Connect to Claude."
2. Select "Continue with Claude," and click it again on the app's page if one opens.
3. Log in to Claude if asked, review the request, and click "Authorize."
4. Finish the app's sign-up steps.
5. On the app's permission page, allow Claude to access the account.

Kenji approves twice: first to tell the app who he is, then to let Claude work in his account with the app.